**Q: I keep seeing Voluum mentioned alongside Claude. What is it, and can Claude actually work with it?**

Voluum is a performance-marketing tracking and analytics platform, used for tracking ad campaigns. It has a plugin listing in the Claude marketplace at claude.com/marketplace/plugins/voluum, and the listing describes its purpose this way: "Manage and analyze your Voluum ad-tracking campaigns directly from Claude." So yes, the two can work together. The listing page carries an "Add to Claude" button. Once Voluum is connected, you can handle both sides of the job from Claude: managing your Voluum ad-tracking campaigns and analyzing them.